A cancellation can lose the race against a Claude API dream, the asynchronous job that reorganizes a memory store. If the job arrives at `completed` or `failed` before the cancel takes effect, the reply will not report it as `canceled`; otherwise it will. Code calling Cancel a Dream (`POST /v1/dreams/{dream_id}/cancel`, in the research-preview Dreams API) can learn the outcome by reading `status` in the response.